**Comparing RAG methods on one chart**

To see whether one retrieval augmented generation (RAG) method beats another, the Claude Cookbook's RAG guide from July 2, 2024 groups bars by metric, with a bar for each method inside every group. Methods run from lowest to highest `end_to_end_accuracy`, the scale is pinned between 0 and 1, and a two-decimal number sits above each bar. This matplotlib and seaborn chart comes from the Python function `plot_performance`, which adds the value labels like this:

```python
for bar in bars:
    height = bar.get_height()
    plt.text(
        bar.get_x() + bar.get_width() / 2.0,
        height,
        f"{height:.2f}",
        ha="center",
        va="bottom",
        fontsize=8,
    )
```